Every month the sales team at Bruno's company is paused around the twentieth, and every month he raises their cap. He administers Claude Enterprise and suspects that a bigger number isn't his only option.

Claude Enterprise's spend controls do three different jobs and work as a set. Spend limits decide the point where usage pauses. Model settings (Default model, Model access, Effort level and Efficient mode) change how quickly members arrive at that point. Spend limit increase requests give members who reach a limit a way to keep going.

Bruno could keep the limit, adjust a model setting so the allowance lasts longer, and handle exceptions through requests. Model settings raise the question of who picks the model. Some organizations decide centrally, while others leave it to members as part of learning to work well with Claude. The controls support either approach.